Twenty messages into planning a family reunion with Claude, a retired nurse realizes that the conversation has wandered. The guest count changed twice, the venue went from a park to a restaurant, and she is spending each reply correcting earlier ideas.

She can keep trying to redirect the conversation, but she has another option. When a conversation with Claude has gone off track, it is sometimes faster to open a new chat with a clearer prompt. She starts a new chat and writes one message containing what she now knows: the final headcount, the restaurant, the budget and the schedule she wants drafted.

Starting fresh isn't the answer every time. A draft that is mostly right can be refined with feedback in the same chat, and effective Claude users learn to tell the two cases apart.